A reader of a support research result gets the bottom line first: a clear, direct Answer, then a Confidence rating of High, Medium or Low and the reasons behind it. Supporting detail follows in Key Findings (grouped per source), Context & Nuance, and a Sources list noting each contribution. Gaps & Unknowns and Recommended Next Steps close the document. This layout is the research brief template that Anthropic's customer-research skill, in the customer-support plugin, gives Claude for synthesizing findings.